Re-signed URLs for images and documents are safe to substitute into a Claude API history under preserved thinking, and so are rotated ones, on one condition: the new URL serves the same bytes as the URL it replaces. The prefix check, which confirms that the conversation before a replayed thinking block is unchanged, does not treat the different address as an edit in that case. The allowance does not extend to a link that returns different content.